To find out whether the service itself is having trouble, an agency whose users work in Claude Desktop connected to Claude for Government can check its published status. An administrator who hears from several users about errors, for example, would open https://status.claude.com and look at the entry named Claude for Government.